A spreadsheet-cleanup agent makes a tool call every few seconds. Its developer turns on prompt caching in the Claude API, then sees that each request still carries the entire conversation and wonders whether anything changed.

Prompt caching does not stop the resending. What changes is the billing and the speed. The prefix, which is the repeated earlier part of the prompt, is billed at the cache-read rate instead of the input price, and it processes faster. That rate differs by model and is a tenth of the input price or less. Each turn pays the cache-write rate, 1.25x the input price, only for content that is new.

Timing works in this agent's favor. The cache's default lifetime is 5 minutes, and the cleanup loop's turns are seconds apart, so the discount applies to most tokens on every turn.